Nobody at the sports-ticketing company has a full list of where Claude runs. One team uses AWS, another tried Azure, and a fan-facing chatbot went live last spring. A design-tool vendor has now asked the company to apply to Anthropic, and a developer must assemble the picture.

For an application from a vendor's link (zero data retention, or Enterprise Frontier Safeguards, which is in beta), cloud admins collect the IDs of the company's other Claude organizations, AWS accounts, Google Cloud projects and Azure subscriptions that use Claude. For Google Cloud, they give project numbers.

The Product team covers the chatbot. It states whether people outside the company use a product that the company built on Claude and whether those people can prompt the model. It also supplies a link to the product with a short description.